**Q: We've got a user-level OAuth token with `meeting:write`. I assumed that lets us schedule Zoom meetings on behalf of colleagues too. Does it?**

It does not. The Zoom plugin's authorization-patterns reference, in the anthropics/knowledge-work-plugins repository, lists creating a meeting for others as an operation that requires an admin-level scope and cannot be done with user-level OAuth. It marks seven operations that way:

| Operation | Admin scope required |
|---|---|
| List all users | `user:read:admin` |
| Create user | `user:write:admin` |
| Get any user's meetings | `meeting:read:admin` |
| Create meeting for others | `meeting:write:admin` |
| List any user's recordings | `recording:read:admin` |
| Delete any recording | `recording:write:admin` |
| Access any user's phone | `phone:read:admin` |

Your `meeting:write` scope covers creating a meeting for yourself. Scheduling for colleagues takes `meeting:write:admin`, the Server-to-Server admin scope.